**The `unknown tool` error result in `run_gate_loop`**

`{"error": f"unknown tool {call.name}"}` is the result that the gate loop in the Claude Cookbook's MongoDB Atlas fraud-review example returns for a custom-tool call with no matching handler. That loop, `run_gate_loop`, is the Python function that services a Claude Managed Agents session's tool calls from a `handlers` dict. It posts this error like any other tool result rather than leaving the call unanswered.

```python
handler = handlers.get(call.name)
result = (
    handler(call.input) if handler else {"error": f"unknown tool {call.name}"}
)
```